`environment_id` and `agent` cannot be left out of a request that creates a scheduled deployment (an agent on a recurring cron schedule) in Claude Managed Agents (beta). Both accept the same shapes as they do in `sessions.create`. A Python SDK call passes them like this:

```python
deployment = client.beta.deployments.create(
    name="Nightly triage",
    agent=agent.id,
    environment_id=environment.id,
    async_tools={"type": "enabled"},
    initial_events=[
        {
            "type": "user.message",
            "content": [{"type": "text", "text": "Run the nightly triage."}],
        },
    ],
    schedule={
        "type": "cron",
        "expression": "0 22 * * *",
        "timezone": "America/New_York",
    },
)
```